At a logistics company, Claude Code traffic passes through a gateway that expects a request header whose value keeps changing. Devon, a platform engineer, has a small script that produces the current value, and he is tired of pasting its result into his configuration whenever the old one goes stale.

The Claude Code setting that fits is `customHeadersHelper`. It generates rotating HTTP headers for a gateway by using a command you provide, so Devon's script becomes the place the headers come from.

Placement matters. His first idea was to commit the key to the repository's `.claude/settings.json` so the whole team would inherit it, but `customHeadersHelper` is limited to user or managed settings. Devon can put it in his own `~/.claude/settings.json`, or ask an administrator to deploy it in the organization's managed settings. Project and local files are not valid locations for it.